**Where a pre-configured SSH connection shows up in Claude Desktop**

A user who is looking for an SSH connection that an administrator just added through `sshConfigs` needs to quit and reopen Claude Desktop first. After that restart, the connection is shown in the environment picker under the name that the administrator gave it. Its heading depends on the app version: releases before 19.28495.1 put it under **SSH**, while Claude Desktop 19.28495.1 and later put it under **Other machines**.